**Message thread encryption uses a server-managed key**

Message threads, a beta feature of the Claude Messages API, hold a conversation, its system prompt and its tools in memory so that later requests can leave them out. While held, these contents are encrypted, and the key is managed by the server. They are never written to durable storage. Encryption does not make the feature eligible for zero data retention or for HIPAA; both statuses are "Not eligible".